An energy-trading company plans to connect its own cloud bucket to safeguards for an internal Claude assistant. The project budget covers cloud work only and assumes Anthropic's staff will do the reviewing.

That assumption needs correcting. With Enterprise Frontier Safeguards (EFS), in beta on Claude Platform, customer-owned storage requires Anthropic Human Review to be off. The reviewing then falls to the customer: people at the company must review Safety Cases. An Organization Admin becomes able to turn off Anthropic Human Review by accepting the EFS terms. The project plan should name the employees who will act as reviewers after setup, next to the cloud admin and Organization Admin who handle configuration.